Surfacing open deals above a set value that have gone two weeks without an update is one sales task a user can phrase as a plain request to Claude. Other such requests attach meeting notes and a follow-up activity to a deal, shift a deal to a different pipeline stage, pull a company's contacts together with recent interactions, or add a new contact tied to an organisation already on record. These tasks are the ones illustrated by the example prompts for the Pipedrive connector in the Claude marketplace.